# Decision guide: activating Agent Skills and placing the catalog

Adding Agent Skills support to an agent involves two linked choices: how the model loads a skill's full instructions (activation), and where the model sees the catalog, the list of skill names and descriptions.

**Can the model read files directly?**

- **No.** A dedicated activation tool is required. The agent registers a tool, for example `activate_skill`, that accepts a skill name and returns that skill's content.
- **Yes.** Both patterns are open. File-read activation is the simplest: the model calls its standard file-read tool with the `SKILL.md` path taken from the catalog, and the file's content comes back as a tool result. Nothing special has to be built. A dedicated tool remains optional here and can still be useful.

**Where should the catalog go?**

| Placement | How it works | Strength |
| - | - | - |
| System prompt | A labeled section, preceded by brief instructions on using skills | Simplest and more broadly compatible; works with any model that has access to a file-reading tool |
| Tool description | The catalog is embedded in the description of the skill-activation tool | Keeps the system prompt clean and couples discovery with activation |

Both placements work. An agent that relies on file reads fits the system prompt section, because the other placement needs an activation tool whose description can carry the catalog. An agent that does register such a tool gets the cleaner result by embedding the catalog in its description.